Subtitles for crime documentaries pass through a Go translation service that calls Claude Fable 5.2 (`claude-fable-5-2`) on the Claude API. Whenever a batch of lines is declined, a home-made queue holds it and a second worker resubmits it to another model later, so episodes finish out of order.

Server-side refusal fallback removes the queue. The request names a fallback model, and that model re-serves a policy decline inside the same call, so the service never has to send a follow-up request.

In the Claude Go SDK this is a beta feature. The call is `client.Beta.Messages.New`, the request includes the `anthropic.AnthropicBetaServerSideFallback2026_07_01` beta, and the `Fallbacks` field lists the backup model. It is documented only for the Claude API and Claude Models on Google Cloud (Anthropic managed). A deployment anywhere else uses the client-side middleware from `lib/betafallback` instead.